The Files API, Messages API, Message Batches API and Models API reject a key from another organization when the request comes from a `limited` cloud sandbox in Claude Managed Agents (beta). File uploads and downloads return 404. Other Files API requests return 403, as do requests to the other three APIs and similar requests. Here "another organization" is one other than the session's organization. These errors reach sandboxes in stages from December 14, 2026.